**My plan is to start Claude Managed Agents sessions without a cap and attach a budget later if one looks expensive. Which Rust call does that?**

That plan won't work: a budget, meaning the session's spending cap, can't be added after the session is created. Decide on the amount beforehand and include it in the `SessionCreateParams` that you pass to the Rust SDK's beta `client.beta().sessions().create` method.

```rust
use anthropic::types::beta::sessions::{BetaManagedAgentsBudget, SessionCreateParams};
use anthropic::types::beta::{BetaCurrency, BetaMonetaryAmount};

let cap = BetaMonetaryAmount::builder().amount("500").currency(BetaCurrency::Usd).build(); // cents: $5
let params = SessionCreateParams::builder()
    .agent(&agent_id)
    .environment_id(&environment_id)
    .build()
    .budget(BetaManagedAgentsBudget::limit(cap));
let session = client.beta().sessions().create(params).await?;
```

Any session that might need a cap should therefore get one in this creation call.